**Q: My agent definition restricts which tools it can use. Do those limits apply when I run Claude Code with `--print`, or only interactively?**

They apply in both modes from Claude Code 2.1.119 onward. That release (April 23, 2026) made `--print` mode honor the `tools:` and `disallowedTools:` fields in an agent's frontmatter, the metadata at the top of the agent definition. This brought `--print` in line with what interactive mode already did.

Version 2.1.119 also changed the `--agent <name>` flag: for built-in agents, it began honoring the `permissionMode` in the agent's definition. If your scripts rely on either behavior, make sure the machine running them has 2.1.119 or later, which `claude --version` will show.